Paging through scanned back issues in a local newspaper's archive viewer means many key presses and long scrolls. The developer worries that one oversized request could lock the viewer up, and asks where the built-in ceiling is.

There isn't one. The beta computer toolset in the Claude Python and TypeScript SDKs sets no limit on `duration`, `repeat`, or `scroll_amount`. The driver, her class that operates the desktop, has to refuse input the desktop shouldn't honor: a `wait` of several minutes, a very large `repeat` or `scroll_amount`, or a point outside the screenshot. She refuses with `ToolError` and leaves the value alone instead of moving it into range. For a point, shifting it would click somewhere Claude didn't choose.

```typescript
// inside the driver's key method; 30 is her own limit
const repeat = input.repeat ?? 1;
if (repeat > 30) {
  throw new ToolError(`repeat ${repeat} exceeds 30`);
}
await this.display.press(input.text, repeat);
```

In Python she would raise `ToolError` the same way.